Unfinished work passes from one oncall to the next as single lines ranked by urgency. A line states the item, a next step phrased as an imperative, the person or team as plain text, and the Slack thread that handled it, with the incident channel added if there is one. Anything inherited from the last report is tagged either "(carried, still open)" or "(carried, dormant — unchanged since `<date>`)"; a handoff with no earlier report leaves the tags out. These rules define the Open items section of the `oncall-handoff` template in Anthropic's claude-tag-oncall plugin.